A student working on a small game sees a tall bar at the right end of the little chart above her Claude Code prompt. The number beside it is low, and she cannot tell whether she is close to running out of room.

The chart belongs to Token Weather, a Claude Code mod in the anthropics/claude-code-playground repository that tracks how full the context window is. It draws the last 12 turns with block characters such as `▁▂█`. Those bars are relative: they are scaled to the fullest turn shown, so growth is visible even at low fill. A tall bar therefore says only how that turn compares with the fullest one on display.

For the absolute figure she should read the percentage, which is tokens over the model's context window. The chart shows the trend, and the percentage shows how full the window is.